**Amazon Bedrock: where user profiles are created and what gets linked**

Amazon Bedrock relies on an outside organization for user profiles, the feature that attributes Claude requests to end customers. You create the profiles in an organization on the Claude API, unless you create them on Claude Platform on AWS instead. Before sending IDs, link each AWS account that sends user profile IDs to Amazon Bedrock to the organization that creates your user profiles.